**Thinking-block prefix checks: a caveat on the cache-cost tests**

Prefix checks on thinking blocks can make the Claude API answer with a 400 error when a request edits the system prompt and also sends back an earlier thinking block. This applies to Claude Fable 5.1, Claude Opus 5.5, Claude Sonnet 5.5, and Claude Haiku 5.5. Anthropic's October 2026 cache-cost tests made that kind of edit and were accepted: the requests left `prefix_mismatch_behavior` unset, and the API let their failing thinking blocks through.